None, Partial or Full: each requirement of a new regulation receives one of these gap ratings once the regulation's wording is set beside the company's current practice. An entry with a partial or full gap also names what is missing. Every entry estimates the effort to close it (a policy update only, a product change, a vendor renegotiation or a new process) and the risk of non-compliance, in terms of penalty range, likelihood of enforcement and reputation. This per-requirement template is Step 3 of the reg-gap-analysis skill in Anthropic's claude-for-legal privacy-legal plugin.